**Code review: a script that prints an agent's notes**

A teammate submitted this Python SDK script for reviewing a Claude Managed Agents memory store, which is a set of text documents ("memories") kept across sessions. Memory stores are in public beta; the SDK supplies the `agent-memory-2026-07-22` header.

```python
for m in client.beta.memory_stores.memories.list(store.id, path_prefix="/notes"):
    print(m.path, m.content)
```

**Comment 1: the prefix lacks its trailing slash.** The store also has `/notes_backup/old.md`. Written as `"/notes/"`, the prefix matches `/notes/a.md` and excludes the backup file.

**Comment 2: the text was never requested.** `list` uses `view="basic"` unless told otherwise, and that view returns only metadata. Add `view="full"` to get `content`. The author may have been thinking of `retrieve`, whose default is the opposite: `client.beta.memory_stores.memories.retrieve(memory_id, memory_store_id=store.id)` includes the text in `content` with no extra argument, which is why `view` is mostly a concern for list endpoints.

**Comment 3: some entries are not documents.** Hierarchical listings mix `Memory` items with `MemoryPrefix` items, directory-like nodes that offer only a `path`. Branch on `m.type`, and read fields such as `content_size_bytes` and `content_sha256` only when it equals `"memory"`.

The revised version:

```python
for m in client.beta.memory_stores.memories.list(
    store.id, path_prefix="/notes/", view="full"
):
    if m.type == "memory":
        print(m.path, m.content_size_bytes, m.content)
    else:  # "memory_prefix"
        print(f"{m.path}/")
```